**When an MCP server needs more than the client declared**

A Model Context Protocol (MCP) server may depend on a client capability, elicitation for instance, that is absent from the `clientCapabilities` in the request's `_meta`. The server then answers with error code `-32021` and names the capabilities that are missing. Inspecting the request's `_meta` and the `server/discover` response shows whether both sides declared what was expected. The name of this error is `MissingRequiredClientCapabilityError`.